Nadia branched her feature off `develop`, which is far ahead of `main`. When she requests an ultrareview, Claude Code's review that runs in a cloud session, it answers `Diff is too large for ultrareview`, counting lines she never touched.

The limit applies to the diff between her branch and the base branch, so a nearer base shrinks it. She can name one:

```text
/code-review ultra develop
```

The review then covers only the diff against `develop`.

If her own change is still over the limits, the other fix is to split it into smaller branches and review each one. The refusal lists the files that contribute the most changed lines, such as `package-lock.json` or `dist/bundle.js`, and moving those to their own branch is the place to start. Her refused attempt didn't use a free run or bill usage credits.